**Writing an error handler for customers whose link has ended**

Code that bills customers through Linked billing, in the Claude Platform OAuth beta, should expect two failures once a connection ends. Unlinking disables the connection's OAuth tokens, so there's no reason to keep them in your secret store, and a call that still presents the customer's access token may be rejected with `401 authentication_error`. Otherwise, an attempt to bill the unlinked customer comes back as `403 user_profile_billing_not_authorized`.